The default key of a Google Cloud bucket used for customer-owned storage in Enterprise Frontier Safeguards (beta) must not be changed. The Terraform file `customer-bucket-setup-gcs.tf` creates an `HSM` Cloud KMS key that encrypts the bucket. Don't disable or destroy that key or its versions, and don't remove its grant to Cloud Storage, because those actions would make the bucket's objects unreadable.